PaperOffice, a document management plugin in the Claude marketplace, lets Claude find documents by what they say, and scans are included. Its listing names four ways of searching: full text, OCR (optical character recognition), meaning and entities. Claude can also read a document's text and its extracted fields, and each value comes with its place in the original document.